A full display name, a website and an avatar are the three details recorded for a notebook author in the Claude Cookbooks. The website may be either a personal site or a GitHub profile URL, and the default avatar address is `https://github.com/<username>.png`. They go in the fields `name`, `website` and `avatar`, nested under the author's GitHub username as the key:

```yaml
github-username:
  name: Full Name
  website: https://github.com/github-username
  avatar: https://github.com/github-username.png
```

The file that stores these records is `authors.yaml`.